Requests from a sales team's internal dashboard to Zoom are being rejected with authentication errors. The analyst who maintains it assumes the API call is wrong and has spent the morning rewriting the request.

She may be looking in the wrong place. The `/setup-zoom-oauth` skill, which ships in the partner-built Zoom plugin for Claude in Anthropic's knowledge-work-plugins repository, names this among its common mistakes: "Treating auth failures as API failures without checking app configuration first." The order it calls for is to check how the Zoom app is configured before concluding that the API is at fault. Debugging auth failures is one of the skill's stated uses, and its scope includes auth debugging and environment assumptions, so the analyst can bring the problem to `/setup-zoom-oauth` and start from the app's configuration.